A firewall administrator who habitually writes rules by numeric address is preparing a Claude for Government rollout. He finds the IP addresses page in the Claude API documentation and begins copying its entries into his rule set. Those entries are the wrong ones for this job. That page covers the Claude API, not the Claude for Government hosts, and Claude for Government does not publish IP addresses for its service and sign-in hosts.

What he does have are hostnames. The service hostname, which Claude Desktop reaches for configuration and model inference, is provided to the agency during onboarding. The sign-in service is a separate host that the agency's Anthropic representative provides. His rules need to let the app reach the first, and let the user's default browser reach both of them along with the agency's identity provider.